The endpoints `/v1/agents`, `/v1/sessions` and `/v1/environments` each correspond to one core concept of Claude Managed Agents. The first serves agents, the persisted and versioned definitions of capabilities and persona. The second serves sessions, which are stateful interactions with an agent. The third serves environments, the templates that define how containers are provisioned. A fourth core concept, the container in which an agent's tools execute, has no endpoint of its own.